**What will I actually be able to do after AI Fluency for Scientists?**

The Claude Academy course AI Fluency for Scientists (beta) names three abilities you should have by the end:

1. **Get help analyzing sensitive data without sharing the data.**
2. **Ask for answers you can check.** These are answers where the code, the assumptions and the sources are shown.
3. **Hand off a whole workflow.** You also learn to test whether you can trust the result that comes back.

The course is aimed at working life scientists, needs no prior AI experience, and teaches mostly through hands-on exercises in Claude.